**Two paths in one request, both needing a check**

Some file requests from Claude name more than one location. In the example below, the source is harmless, but the destination points outside the memory folder:

```json
{
  "command": "rename",
  "old_path": "/memories/draft.txt",
  "new_path": "/memories/../../secrets.env"
}
```

An application that inspected only `old_path`, or skipped `rename` entirely, would let the operation escape `/memories`. Since the application runs every operation itself, it must validate each path of each command before acting. This requirement is the path traversal protection that Claude's client-side memory tool expects from an implementation.